An admin form at a podcast network has a box labeled "monthly cap in dollars". A manager types 750, and the developer is about to forward that number unchanged.

That would set the wrong cap. In the Spend Limits API, which is for Claude Enterprise organizations only, monetary values are decimal strings in minor currency units, such as cents. A 750-dollar cap in USD is written `"75000"`:

```python
import anthropic

client = anthropic.Anthropic()

spend_limit = client.beta.organization.spend_limits.set(
    scope={"type": "user", "user_id": "user_01AbCdEfGh"}, amount="75000"
)
```

This Python SDK call needs an Enterprise Admin API key with `write:spend_limits`.

Reading follows the same convention. When the form displays spending from the Usage and Cost Analytics API, `cost.amount` is also a decimal string in minor units. Its unit depends on that row's `cost.currency`, so check the currency before converting the figure for display.